Two conditions bring a business into scope: it collects personal information of California residents, and it meets a threshold based on revenue, data volume or data sale. That is how `compliance-check`, the compliance review skill in the legal plugin of the anthropics/knowledge-work-plugins repository, defines the reach of the California Consumer Privacy Act and California Privacy Rights Act, abbreviated CCPA / CPRA. The skill assists with legal workflows and does not give legal advice.